**I'm new to this plugin. Is investigation-query only for looking up what one particular person said?**

No, its examples show three kinds of query. The `investigation-query` skill in the Employment Counsel Plugin of Anthropic's claude-for-legal repository illustrates a question about what the respondent said regarding a particular event, a comparison of the complainant's and respondent's accounts, and an open question about what is missing:

```
/employment-legal:investigation-query [matter name]
What did the respondent say about the December team dinner?
```

```
/employment-legal:investigation-query [matter name]
Where do the complainant's and respondent's accounts conflict?
```

```
/employment-legal:investigation-query [matter name]
What do we still need?
```

Each one is answered against the investigation log for the named matter.